Oluwaseun is writing a thin internal client for his logistics company's agents on Amazon Bedrock. Before he estimates the work, he wants to know how many calls he must wrap to cover the saved versions in a memory store.

The answer is three. The beta Memory Versions API for Amazon Bedrock offers list, retrieve and redact, and all of them sit under `/anthropic/v1/memory_stores/{memory_store_id}/memory_versions`:

```
GET  /anthropic/v1/memory_stores/{memory_store_id}/memory_versions
GET  /anthropic/v1/memory_stores/{memory_store_id}/memory_versions/{memory_version_id}
POST /anthropic/v1/memory_stores/{memory_store_id}/memory_versions/{memory_version_id}/redact
```

The first line is List Memory Versions, the second is Retrieve a Memory Version, and the third is Redact a Memory Version. Because they share a prefix, Oluwaseun can build the base path once from the store's ID. List uses that base as it is, retrieve appends the version's ID, and redact appends the version's ID plus `/redact` and switches the method to POST.